Priya is tuning a checkout form in Claude Code on her Max plan. She turned on the speed toggle an hour ago, then picked Opus 5.6 from the model list. The toggle still reads **ON**, yet replies arrive at their usual pace.

The toggle is fast mode, a higher-priced configuration that makes supported models respond up to 2.5x faster. On the Anthropic API, subscription plans included, it isn't generally available for Opus 5.6. When you select Opus 5.6 with fast mode on, the model runs at standard speed, and `/fast` keeps showing **ON** anyway.

To get the speed back, Priya switches to Opus 5.5, which supports fast mode and needs Claude Code v2.1.280 or later:

```
/model claude-opus-5-5
```